# Design note: managing Claude Desktop on 3P from the Enterprise Admin Console

## Context

An organization that runs Claude Desktop in third-party (3P) mode, where inference goes through a provider it configures, needs a place to manage the app's configuration. It can author the configuration in MDM (device management software), host its own bootstrap server, or use the Enterprise Admin Console for Desktop 3P. The console is found under **Organization settings** on claude.ai. This note records which terms apply when the console is chosen.

## The console

Anthropic hosts the console, and using it is subject to Anthropic's Commercial Terms of Service.

## How far the Commercial Terms reach

For an organization that uses the console, the reach depends on the inference provider.

| Provider | Reach of the Commercial Terms |
|---|---|
| Google Cloud's Agent Platform, Amazon Bedrock, Microsoft Foundry, or a compatible gateway | Use of the Enterprise Admin Console only, unless mutually agreed otherwise |
| Claude Platform on AWS or Claude Models on Google Cloud (Anthropic managed) | Use of the console, and also the users' conversations |

A team that manages its settings in the console and reaches Claude through a compatible gateway therefore falls in the first row. If it later switches to Claude Platform on AWS, it moves to the second row, where the terms govern conversations too.

## The desktop application

The application has its own license statement. Use of Claude Desktop, 3P mode included, is subject to the Commercial Terms of Service. An existing commercial agreement between the organization and Anthropic also continues to apply to use of the application, except where both parties have mutually agreed to something else.